**Q: When I eval Claude models, is a single overall score on normal inputs all I need?**

Claude Academy's eval for the fictional consultancy Meridian goes further. Its 50 cases, each a project report from which one prompt extracts three fields, mix three kinds of input: 30 typical reports, 10 that cover several projects at once, and 10 with no risk section. Each model's score is broken down by kind. In the August 2026 run, Claude Haiku 4.5 scored 90% on typical reports, 100% on multi-project reports, and 50% on missing-risk reports, for 84% overall. The breakdown showed a weak spot that typical reports alone would have hidden. Those scores belong to that task and prompt, and results will differ on newer models.